Binding to one fixed service account, identified by its ID, has a dedicated object type among the Claude API's beta federation rule types. Federation rules are part of workload identity federation, and their endpoints begin with `/v1/organizations/federation_rules` and take an OAuth access token with the `org:admin` scope. The object that expresses the binding to a service account is named `BetaServiceAccountTarget`.